Only two failures are worth re-issuing in a streaming Claude tool loop built on the beta TypeScript tool runner: tool-input JSON that cannot be parsed, and a connection that drops mid-stream. The `catch` block finds them by elimination. It rethrows API errors, rethrows the error class that the application defined for cut-off output, and rethrows once the attempt counter reaches 2. The two classes tested are `Anthropic.APIError` from the SDK and the application's own `TruncatedToolInput`.

```typescript
class TruncatedToolInput extends Error {}

// inside catch (err), with attempt as the retry loop counter:
if (err instanceof Anthropic.APIError || err instanceof TruncatedToolInput || attempt >= 2) throw err;
```